Widening one rule looks like the shortest way to give a second namespace Claude API access, but it is the wrong move for SPIFFE workloads under Anthropic's Workload Identity Federation. Each workload that a rule matches maps to the same Anthropic service account, so a broader prefix puts both namespaces behind one identity. Keep them apart instead: add a second federation rule whose `subject_prefix` covers only the new namespace's path, and point it at a separate Anthropic service account created for that namespace.